"Share cloud sessions" is an admin setting for Claude Code on the web. In the Claude Code 2.1.273 release its location changed: it had been on the Claude Code page, and it moved to live under Data and privacy. In the new location, Data and privacy admins can also manage the setting.